Grok Build's review agents check every change for vulnerabilities, according to the platform's Claude Marketplace listing, and they suggest fixes before anything reaches production. The listing places this under the heading "Deploy secure code, every time". Grok Build itself is an AI coding platform powered by Claude, designed for teams and agents to build software together.